**Troubleshooting: missing methods on users and invites in the Anthropic Rust SDK**

These entries cover the beta resources `client.beta().organization().users()` and `client.beta().organization().invites()` in the Anthropic Rust SDK.

**Symptom: `create` cannot be found on `users()`.** The method does not exist on that resource. For reading and editing, `users()` provides `retrieve(UserRetrieveParams)` as a GET and `update(UserUpdateParams)` as a POST on `/v1/organizations/users/{user_id}`, each returning `BetaOrganizationUser`, plus `list(UserListParams)`, which calls `GET /v1/organizations/users` and returns `Page<BetaOrganizationUser>`. If the intent was to create an organization invite, use `invites().create(InviteCreateParams)`, which sends `POST /v1/organizations/invites` and returns `BetaOrganizationInvite`.

**Symptom: `update` cannot be found on `invites()`.** Invites have exactly four methods: `create`, `retrieve`, `list` and `delete`. An existing invite can be inspected with `retrieve(InviteRetrieveParams)`, which calls `GET /v1/organizations/invites/{invite_id}` and returns `BetaOrganizationInvite`. The method `list(InviteListParams)` calls `GET /v1/organizations/invites` and returns `Page<BetaOrganizationInvite>`. An unwanted invite goes away through `delete(InviteDeleteParams)`, which sends `DELETE /v1/organizations/invites/{invite_id}`.

**Symptom: `delete` works on `invites()` but not on `users()`.** The user resource names this operation `remove`. Calling `remove(UserRemoveParams)` sends `DELETE /v1/organizations/users/{user_id}`.

**Symptom: a type mismatch after removing, deleting or signing out.** Check which type the method returns. Deleting an invite gives `InviteDeleteResponse`, not `BetaOrganizationInvite`. Removing a user gives `UserRemoveResponse`, not `BetaOrganizationUser`. By contrast, `sign_out(UserSignOutParams)` does return `BetaOrganizationUser`, and its request is `POST /v1/organizations/users/{user_id}/sign_out`.